# Incident review: a refused run and ten timeouts

This hypothetical review concerns a Claude Managed Agents session (beta, `managed-agents-2026-04-01`) whose agent used dynamic workflows. A workflow run is a unit of many-piece work that the agent starts and that gets its own threads.

**What happened.** An operator interrupted the session while ten runs were open, and the runs went idle. The operator then asked the agent for an unrelated batch. No new run appeared. The stream carried a `workflow_run.error` with `error.type: "max_workflow_runs_error"` and `workflow_run_id: null`. Two days later the ten paused runs had ended with `result.error.type: "timeout_error"`.

**Why the start failed.** A session may have 10 runs open at once by default, and idle runs are included. The cap is server-set and not configurable. At the cap the server refuses the start, creates no run and returns an error to the agent's tool call. The team's guess that the session had used up a lifetime quota was wrong, since a session may start any number of runs over its life.

**Why paused runs expired.** A run's lifetime is 24 hours by default, and a pause might not stop that time from passing. The agent can choose a shorter lifetime for a run; client code cannot set it.

**Follow-up actions.**

1. After an interrupt, send a `user.message` asking the agent to resume its runs, or ask it to stop them.
2. Alert on each ended run's `result.error.type`: `timeout_error` (lifetime outlived), `thread_limit_error` (over the server's lifetime thread limit), `unknown_error` (over another server workflow limit after the start) and `program_error` (broke a workflow rule that is not a limit). A `workflow_run.error` precedes each of the last two.